storefront-mcp-server, the MCP server in `anthropics/commerce-agents` that a shopping agent hosted on Managed Agents calls, serves 13 tools:

- `search_products`
- `get_product_details`
- `get_cart`
- `add_to_cart`
- `update_cart_item`
- `remove_from_cart`
- `get_preferences`
- `save_memory`
- `recall_memories`
- `get_orders`
- `get_order_status`
- `search_policies`
- `get_fulfillment_options`

Four of them are writes (`add_to_cart`, `update_cart_item`, `remove_from_cart` and `save_memory`), and the remaining nine are reads.